**From a weather function to a Claude API tool definition**

A weather function that always needs a city and state, and that accepts only two temperature units, converts directly into JSON for the Claude Messages API. The two allowed units become an `enum`, the mandatory city appears under `required`, and every parameter carries explanatory text. The result is the client tool `get_weather`, sent in the `tools` parameter:

```json
{"name": "get_weather",
 "description": "Get the current weather in a given location",
 "input_schema": {
   "type": "object",
   "properties": {
     "location": {"type": "string",
                  "description": "The city and state, e.g. San Francisco, CA"},
     "unit": {"type": "string",
              "enum": ["celsius", "fahrenheit"],
              "description": "The unit of temperature, either 'celsius' or 'fahrenheit'"}
   },
   "required": ["location"]}}
```